Ending the loop is your decision when an agent runs on the Messages API. A simplified Python loop checks each reply from `client.messages.create()`, stored as `response`, like this:

```python
if response.stop_reason == "end_turn":
    break
```

Claude Managed Agents (beta) moves that determination to the session. Once the agent has no further work, the session announces it by emitting an event of type `session.status_idle`.